**Q:** I left `DeleteSkill` out of a role's policy on Claude Platform on AWS, so that role can't remove anything from our skills. Right?

**A:** Only if the role also lacks `UpdateSkill`. `DeleteSkill` governs `DELETE /v1/skills/{id}`, the removal of a whole skill. Changes to a skill's versions map to the IAM action `aws-external-anthropic:UpdateSkill`:

```text
POST   /v1/skills/{id}/versions            UpdateSkill
DELETE /v1/skills/{id}/versions/{version}  UpdateSkill
```

A role with `UpdateSkill` can therefore delete individual versions without holding `DeleteSkill`. The same mapping applies to creation: publishing a new version requires `UpdateSkill`, not `CreateSkill`, which covers `POST /v1/skills`. Since one action authorizes both version routes, granting it for publishing also grants version deletion. Both are CloudTrail Data events.